A university lab's IT coordinator knows the lab has around sixty Workspaces in its Anthropic organization, yet his script prints exactly twenty names each time it runs. He assumed the rest had been deleted.

Nothing is missing. The Claude API's List Workspaces endpoint, `GET /v1/organizations/workspaces`, returns results one page at a time, and the optional `limit` query parameter sets how many items a page holds. When `limit` is not given, it defaults to `20`. Any value from `1` to `1000` is allowed.

```bash
curl "https://api.anthropic.com/v1/organizations/workspaces?limit=100" \
    -H 'anthropic-version: 2026-10-21' \
    -H "Authorization: Bearer $ANTHROPIC_API_KEY"
```

With `limit=100`, all sixty fit on one page. An organization with more than 1000 Workspaces cannot get them in a single call, since `1000` is the maximum, and has to request further pages with `after_id`.